**Why function names, docstrings and type hints matter in MCP tools**

To call an MCP tool correctly, Claude works from a name, a description and an input schema, so vague wording in any of them is a problem. The function body is no help, because the Python code is never shown to Claude. In the MCP Python SDK these pieces come from the function's name, its docstring and type hints such as `hour: int`, producing output like this excerpt:

```json
{
  "name": "find_available_rooms",
  "description": "Find rooms that are available for one hour and seat enough people.",
  "inputSchema": {"type": "object", "properties": {"hour": {"type": "integer"}}}
}
```

The generated object is called the tool definition.